**Why a new effort pick may not take hold right away**

Claude continuing at the previous effort level just after you switch models in Claude Code is expected. A level chosen with the left and right arrow keys in the `/model` picker is only guaranteed to begin by your next message, and work done in the meantime can still use the earlier level. If the new level never applies, look for a higher-priority source. A set `CLAUDE_CODE_EFFORT_LEVEL` variable is one, and its level is used instead of the picker's for as long as it applies.